**My Claude Code settings file has `defaultMode` set, but I want this one session to begin in plan mode. Also, a teammate uses a mode called `manual`. Is that something separate?**

Start Claude Code with `--permission-mode`, which picks the permission mode the session begins in and takes priority over `defaultMode` in settings files:

```bash
claude --permission-mode plan
```

The accepted values are `default`, `acceptEdits`, `plan`, `auto`, `dontAsk`, `bypassPermissions`, and `manual`. As for your teammate, `manual` isn't a separate mode. It's an alias for `default`, so either name starts the session in the same mode.